Claude Code Desktop gives Claude direct control of Apple's iOS Simulator through the iOS Simulator pane, a public beta feature on macOS that shows your running app next to the conversation. Because the control is direct, the computer use feature isn't needed, and your screen stays free for you to keep using. The Claude Code CLI works differently: from the command line, Claude reaches the iOS Simulator through computer use instead.